Faced with Claude Cowork for the first time, a school administrator named Beatriz feels she should configure everything before doing any real work, and so she has done nothing for a week.

A gradual order is the one most people follow. They start with connectors, which link Claude to the tools where their work lives, and Instructions, the standing rules for tone, formatting and conventions. They write a skill, an instruction file for one repeatable task, after running the same task a few times. They share it once a teammate asks how to set theirs up the same way. For Beatriz, that means connecting Microsoft 365 and writing a few rules today, creating a skill after her third or fourth parent newsletter, and sharing it when the office manager asks about her setup.